A game studio's release manager has taken over the production area of its Anthropic organization and suspects that old automation accounts are still attached. He wants to see them all, inspect a few, edit one, drop another and add the new deploy job.

Because he starts from one workspace, the matching beta resource in the Anthropic Python SDK is `client.beta.organization.workspaces.service_accounts`.

```python
sa = client.beta.organization.workspaces.service_accounts
sa.list(workspace_id)
sa.add(workspace_id, **params)  # params: request fields
sa.retrieve(service_account_id, workspace_id=workspace_id)
sa.update(service_account_id, workspace_id=workspace_id, **params)
sa.remove(service_account_id, workspace_id=workspace_id)
```

`list` sends GET /v1/organizations/workspaces/{workspace_id}/service_accounts and returns `SyncPageCursor[BetaServiceAccountWorkspaceMember]`, and `add` sends POST to that path. The `retrieve` (GET), `update` (POST) and `remove` (DELETE) methods use /v1/organizations/workspaces/{workspace_id}/service_accounts/{service_account_id}. A `BetaServiceAccountWorkspaceMember` comes back from `add`, `retrieve` and `update`, while `remove` returns `ServiceAccountRemoveResponse`.